**Q: The context usage indicator in Claude Code for VS Code appears right after the first reply now. I liked it better when it stayed hidden for a while. Any setting?**

There is one. Claude Code 2.1.361 (January 6, 2027) changed the context usage indicator in the VS Code extension's new look to show from the first reply. To restore the previous behavior, set `claudeCode.contextUsageThreshold` to 50:

```json
{
  "claudeCode.contextUsageThreshold": 50
}
```

The change was listed for the new look in VS Code, so that is where you'll see the indicator from the start of a conversation.